The finding that target engagement does not equal degradation, along with a map of the degradable kinome, came out of a failed plan. Molecules made to degrade one specific kinase did not work on that target, so they were tested across the kinome systematically. This account, and the verdict that the result was more influential than success of the original plan would have been, is the PROTAC Discovery example in the Adversity Response Planning skill of Anthropic's Bio-Research plugin.